A retail chain's vice president reads only the top of any document, while her analyst always asks how a number was calculated. An HR coordinator needs one workforce report that serves both readers.

The people-report skill in Anthropic's human-resources plugin, from the knowledge-work-plugins repository, uses a Markdown template headed with the report type and date, followed by five sections:

```markdown
## People Report: [Type] — [Date]

### Executive Summary
[2-3 key takeaways]

### Key Metrics
| Metric | Value | Trend |
|---|---|---|
| [Metric] | [Value] | [up/down/flat] |

### Detailed Analysis
[Charts, tables, and narrative for the specific report type]

### Recommendations
- [Data-driven recommendation]
- [Action item]

### Methodology
[How the numbers were calculated, any caveats]
```

The vice president gets 2-3 takeaways first and a table marking each trend as up, down, or flat. The analyst finds the calculations and caveats under Methodology at the end.